**Missing scopes hide comments and attesters**

When an API key lacks both `read:compliance_user_data` and `read:org_audit`, the Claude Compliance API withholds part of an organization's security posture. No attestation shows who made it, because each `attested_by` is null, and none shows its saved text, because each `comment` is null too. The response from `GET /v1/compliance/organizations/{organization_id}/security_posture` signals this cause in its status field for comments:

```json
"comments_status": "not_permitted"
```